A retired machinist installed the chip-flashing program for his own user account weeks ago, and now he cannot remember where it went. He asks his daughter whether the setup for his new handheld will be able to locate it.

The m5-onboard skill, from the cwc-makers plugin in Anthropic's claude-plugins-official repository, first checks whether `esptool` is importable through `importlib.util.find_spec("esptool")`. As a backstop it also searches for the esptool binary in a fixed location per operating system: `~/Library/Python/*/bin/` on macOS, `~/.local/bin/` on Linux, and `%APPDATA%\Python\Python3XX\Scripts\` on Windows. The Windows folder is where `pip install --user esptool` puts the executable, and `detect.py` looks there directly, so the skill still works when that directory is missing from PATH.